When generated designs reflect the clutter of a messy codebase or the gaps of an incomplete file, look at the material that was imported. Flaws in that material carry through to the output, because the result can't be better than what went in. This known limitation belongs to design system import in Claude Design, the step where you attach or import the colors, typography and component patterns that Claude should build with.